To finish testing sooner, the builder of an interactive-fiction game wrote a script that plays one long conversation and switches the top-level effort from low to medium halfway through, logging spend for each half. The medium half looks surprisingly costly.

The script design contaminates the result. On the Claude Messages API, top-level effort shapes the rendered prompt, so changing it mid-conversation can invalidate all or part of the prompt cache. A raw-API probe on a current top-tier model re-billed the full prefix on 3 of 3 effort switches and on none of 9 same-effort continuations. That cache invalidation noise lands in the effort arm's cost numbers. The builder should keep effort fixed within any session whose cost is being measured, running a separate session for each effort level under comparison.